Suppose a reply from Claude Opus 4.5 should skip any introduction and open directly in a set format. A developer can write the opening words and send them as the final entry of `messages` in the Messages API request, with the role `assistant`. Claude Opus 4.5 then continues from those words. The technique is known as a prefill. It is limited to Claude 4.5 and earlier models that haven't been retired on the platform being used, and Claude Opus 4.5 itself is deprecated on Anthropic-operated platforms. Any other model rejects it with a 400 error.